**Glossary for compaction with preserved thinking**

These terms describe on-demand compaction on the Claude API, a beta feature (`compact-2026-09-04`).

**Preserved thinking.** A replayed `thinking` block carries a signature, and the API checks that the conversation before the block is unchanged. Claude Fable 5.1 is one model that has it.

**Background compaction; keep-tail compaction.** Two harness patterns: summarizing while turns continue, and summarizing old turns while retaining recent ones. On-demand compaction is the append-only form of both, so neither requires an edit to history.

**Summarized messages.** The `messages` sent in the compaction request. They have to match those of a request that was already sent, with nothing added or removed.

**Kept turns.** Everything appended after the summarized messages. They must follow those messages directly, and the first one must not be mergeable into the last summarized message. The API would merge a message of the same role, or a `role: "system"` message. Reusing an earlier request's exact `messages` satisfies both conditions.

**Compaction block.** The signed summary. A successful response has `stop_reason: "compaction"` and contains this one block and no other content.

**Empty result.** The response when no summary could be written. Its status is still 200, its `content` is empty, and its `stop_reason` comes from the summarization call itself.

**Custom instructions.** Developer text in `instructions` that takes the place of the entire server summarization prompt. It must itself request text only and no tool call. A blank value is handled as if the field were missing.

**Summarizer input.** For on-demand compaction, this is the whole conversation with earlier thinking, whether or not `instructions` are set. Threshold compaction, a separate feature, leaves earlier thinking out when custom instructions are used on a model with preserved thinking.